The README for a language-learning app's lesson-generator agent was copied from an old template, and one inherited line says the AI vendor keeps nothing after a run. The developer tidying the file wants to know whether the line is true before leaving it in.

It should be rewritten. The agent is built on Claude Managed Agents (beta), and Managed Agents, including its agent toolset of built-in tools like `bash` and `write`, is not eligible for zero data retention (ZDR). There is one exception: self-hosted Managed Agents under Legacy ZDR. Unless the app's deployment matches that description, the exception does not cover it. Sessions in Managed Agents are stateful resources, and their transcripts persist until deleted. An accurate replacement line would state that the lesson generator uses `/v1/agents`, `/v1/sessions` and `/v1/environments`, that these are not ZDR-eligible outside that exception, and that transcripts remain until the team deletes them.